**Where `2026-10-21` and `managed-agents-2026-04-01` go**

Two dated values appear in the example curl call for List Memories in the Claude API beta on Amazon Bedrock:

```bash
-H 'anthropic-version: 2026-10-21' \
-H 'anthropic-beta: managed-agents-2026-04-01'
```

The value `2026-10-21` is a version string and travels in `anthropic-version`. The value `managed-agents-2026-04-01` is a beta name and travels in `anthropic-beta`, a header that takes an array of such names. This endpoint marks both headers as optional.